**A first-week conversation about access to the Spend Limits API**

A new IT administrator asked her team lead what she needed before scripting per-member spend caps for Claude.

*Administrator:* Can any Anthropic customer call the Spend Limits API?

*Lead:* No. The organization has to be on a Claude Enterprise plan. A Claude Platform organization, the kind managed in Claude Console, has no access to these endpoints. We are on Enterprise, so we qualify.

*Administrator:* Which credential do I use, and can I make it myself?

*Lead:* The API takes an Enterprise Admin API key. Our primary owner creates it in claude.ai and picks its scopes while doing so, so send your request to him. If you test with cURL, put the key in the `x-api-key` header and send the `anthropic-version` header with it.

*Administrator:* Someone mentioned usage credits. Do those matter?

*Lead:* That depends on how the Enterprise plan is billed. A usage-based plan needs no usage-credit setup. A seat-based plan must have usage credits turned on.

*Administrator:* We pay by seat. Where is the switch?

*Lead:* Open Organization settings in claude.ai at https://claude.ai/admin-settings/usage. The toggle has one of two labels, "Turn on usage credits" or "Enable extra usage", so look for both before deciding that it is missing.

*Administrator:* And if I can't switch it on?

*Lead:* Then ask the primary owner, an organization owner or our Anthropic account team. Those are the people to go to for help with that toggle.